**Q: Paid levers in a Claude API latency search can get priced without being run. Does the same go for stepping up to a larger model or raising effort?**

Those two are handled differently. In a measured latency search on a Claude API workload, a larger model or a higher effort level does count as a paid lever. Its cost per task, however, is known only once it has run, so it can't simply be priced in advance.

The sweep across model, effort and thinking therefore gives it the quick first pass and judges it on the cost measured there. Other paid levers are generally priced and described rather than measured when no cost limit per task was named and speed wasn't requested at any price.